Supply tokens and rewards in a DeBank DeFi position are read from two fields, `asset_token_list` and `reward_token_list` respectively, found by walking each protocol's `portfolio_item_list` in the `all_complex_protocol_list` response. To label a position, the item `name` (for example "Liquidity Pool" or "Lending") is used alongside the protocol `name`. This is how tres-asset-balance-validation, a skill of the TRES Finance plugin for Claude Code, prepares DeBank positions for comparison with TRES data.